Priya runs a team of business development reps and wants to separate two things: how much her people look into prospects, and how much they actually do something with them. The manager-report skill in the partner-built Common Room plugin (anthropics/knowledge-work-plugins) has a metric for each.

`contactsResearched` counts contacts the rep viewed, opened profiles of, copied the email or phone of, or emailed. `recordsActioned` counts records the rep messaged, sent somewhere, changed segment status on, or completed a task for. Both can be grouped by `rep`, `team` or `segment`, or by pairs of these. A play is looked up as a segment, so the `segment` grouping shows where the work went.

For Priya's question, Claude requests both metrics from `commonroom_query_analytics` grouped by `["rep"]`. The skill lists named reps alphabetically with raw counts and does not score, rank or compare them.